SEO & GEO & AEO Optimizer - Automations.app, a 19-skill plugin on the claude.com marketplace, includes guidance on Poptin as an optional part. Its listing says that this Poptin guidance helps capture leads and follow up with opted-in subscribers, meaning people who have agreed to be contacted. The rest of the listing concerns search work such as technical site checks, link audits and content planning.